Opening an Anthropic support ticket about a call made through Claude Platform on AWS calls for a different identifier than searching CloudTrail for the same call. The ticket needs the Anthropic ID, which is the secondary one and arrives in `request-id`. The CloudTrail search needs the primary ID, which is the one CloudTrail indexes. That AWS request ID is obtained with the SDK's raw-response accessor from the header `x-amzn-requestid`.